After a team upgrades a classic Claude project, its analytics can live under two unconnected IDs. The original is archived and retains its chats, while the project created in the new projects experience receives a separate `chan_` ID, with no field tying the pair together. In the Claude Enterprise Analytics API, the original is reported by `/v1/organizations/analytics/apps/chat/projects` and the new one by `/v1/organizations/analytics/projects`. No ID shows up in both, so complete coverage needs both calls. Reading only the classic endpoint can show usage falling as people move over.